# Lecture notes: six older models and Claude Sonnet 5.6, sorted by thinking and cost

Starting models for a Messages API migration to Claude Sonnet 5.6 fall into two groups, and thinking separates them.

**Group one: code that never asked for thinking.** From Claude Sonnet 4.6, Claude Sonnet 4.5, Claude Sonnet 4 and Claude Haiku 4.5, the biggest change is that thinking is always on. This Python request omits `thinking`, and Claude Sonnet 5.6 still runs it with thinking:

```python
response = client.messages.create(
    model="claude-sonnet-5-6",
    max_tokens=4096,
    messages=[{"role": "user", "content": "Classify this support message"}],
)

for block in response.content:
    if block.type == "text":
        print(block.text)
```

The same four models share a counting change: a given text becomes about 30 percent more tokens on Claude Sonnet 5.6.

**Group two: Claude Sonnet 5 and Claude Haiku 5.5.** These face an identical trio on Claude Sonnet 5.6. Thinking can't be disabled, forced tool use (tool choice `any` or `tool`) returns errors, and edits to earlier turns return errors. Code from Claude Sonnet 5 also sees default effort go from `high` to `medium`.

**Price, relative to the starting model.**

- Claude Sonnet 5.6 has a lower price per token than Claude Sonnet 4.6, Claude Sonnet 4.5 and Claude Sonnet 4.
- Its input and output prices equal those of Claude Sonnet 5.
- Its price per token is higher than that of Claude Haiku 5.5 and Claude Haiku 4.5.

A move from Claude Haiku 4.5 therefore combines a higher rate with a larger token count, while a move from the three 4-series Sonnet models pairs the larger count with a lower rate.